Say a Claude Managed Agents session calls your custom `run_tests` tool and the call is already cleared to go ahead. Your TypeScript client executes it with the name and input on the event, wraps the output in a text block, and replies under the event's own ID. `callTool` below is your own function.

```typescript
if (event.type === "agent.custom_tool_use" && event.evaluated_permission === "allow") {
  const text = await callTool(event.name, event.input);
  await client.beta.sessions.events.send(session.id, {
    events: [{
      type: "user.custom_tool_result",
      custom_tool_use_id: event.id,
      content: [{ type: "text", text }],
    }],
  });
}
```

The value that selects this direct path is `"allow"` in `evaluated_permission`.